Tool permission requests from subagents, like other blocking events, surface in one condensed view of a Claude Managed Agents (beta) session, along with the points where subagent work starts and ends. The complete detail of a subagent's activity is left out of that view and is examined in the subagent's own session thread. The condensed view is the primary thread, meaning the session-level event stream at `/v1/sessions/{session_id}/events/stream`.